Who supervises, and when does a matter go up to the supervising attorney? That framing is intended for legal aid and clinic users setting up Anthropic's Corporate Counsel Plugin. A government user is asked instead about the approval chain within the agency or office, and people working in-house or at midsize or large firms receive the escalation chain question as designed in Part 1 (company profile). All three routes are defined in the cold-start interview skill of corporate-legal in the anthropics/claude-for-legal repository.